Charm Industrial chose Claude after evaluating multiple AI models. Kevin Niparko, the carbon removal company's Head of Product, called the reason "the optimal balance of intelligence and speed." In Anthropic's case study he said: "Claude delivers exactly what we need—high intelligence that consistently provides accurate answers without the long wait times we've seen with other models." Charm applies Claude to varied work, from analyzing complex geological surveys to generating code for system migrations.